# Four misconceptions about Claude's monthly recap

The monthly recap, on the Reflect page in Claude's Settings, summarizes a person's use of Claude. It is available with memory on for Free, Pro, Max and Ultra plans.

**"Every chat I had is summarized."** Some are left out by design. Incognito chats don't feed the recap, and neither do conversations that use a health integration such as Apple Health or Health Connect. Conversations that used your linked accounts in Personal Finance are excluded along with their titles. The time you had Claude open during these chats is recorded all the same.

**"Nothing on the recap page counts toward my limits."** Viewing the page doesn't count toward your plan's usage limits. Starting a conversation from one of its suggestions does, exactly as any other chat would.

**"Turning the recap off resets my other settings."** Disabling the recap, which is done by switching off **Generate memory from chats**, leaves your chat history alone. Break reminders and quiet hours that you already set also remain; they live in **Settings > Wellbeing**, or **Settings > Time and focus** in the older Settings layout. The recording of the time you have Claude open carries on.

**"Delete stored reflections wipes everything for good."** That option removes stored recaps and can't be undone, but its reach is narrower than the phrase suggests. Your chats stay, your goals stay, and so do the ratings and notes you sent as feedback and the record of the time you have Claude open. A fresh recap may also be generated on your next visit to the page if memory remains on.